Produce, get scored, revise, repeat: a session can run this cycle on its own, by default for up to 3 iterations and for as many as 20 when the developer asks for more. The scoring comes from a grader, an evaluator that is set up automatically and that measures the artifact against a rubric of criteria. Its feedback is what the agent works from on the next pass. In Claude Managed Agents, which is in beta, this mechanism is called an outcome, and the iteration count is controlled by the optional `max_iterations` field of the `user.define_outcome` event.